Some existing Claude for Government users stay put even when a changed rule points them to another organization at sign-in. Accounts managed by the directory, meaning created or linked through SCIM, respond only to provisioning rules. A Primary Owner stays unless two conditions both hold: they are a tenant administrator, and another active Primary Owner exists in their organization. Other people who match a rule with a different target are moved at their next sign-in, because sign-in rules are evaluated each time someone signs in.